An IT administrator is writing the connection settings that will let the accounting team build ERP rules with Claude Code, and he needs the exact list of permissions. The team uses the tres-erp-rule-suggestions skill from the TRES Finance plugin, which works through a tres-finance MCP server that gives GraphQL access to the Tres Finance API.

His MCP config should include the tres-finance server with permissions for `get_viewer`, which identifies the connected organization, and for `graphql_query` and `graphql_mutation`, which execute GraphQL queries and mutations. It also needs read/write access to six entities: `internalAccount`, `integrationAccount`, `erp`, `subTransaction`, `transaction` and `report`.

Several of these appear in the skill's first data-fetching step: wallets come from `internalAccount`, the chart of accounts from `integrationAccount`, existing rules from `erp`, and transaction counts from `subTransaction`.